**Validated parameters at every step of an agent**

An agent that calls one function for flights and another for hotels needs correctly typed arguments from both. With the Claude API's Python SDK, pass the two definitions in the same request, give each a separate schema that lists its required fields and sets `"additionalProperties": False`, and run calls when the response stops with `tool_use`. Marking each definition `"strict": True` applies strict tool use to both tools.

```python
flights = {
    "name": "search_flights",
    "strict": True,
    "input_schema": {
        "type": "object",
        "properties": {
            "origin": {"type": "string"},
            "destination": {"type": "string"},
            "departure_date": {"type": "string", "format": "date"},
            "travelers": {"type": "integer", "enum": [1, 2, 3, 4, 5, 6]},
        },
        "required": ["origin", "destination", "departure_date"],
        "additionalProperties": False,
    },
}

hotels = {
    "name": "search_hotels",
    "strict": True,
    "input_schema": {
        "type": "object",
        "properties": {
            "city": {"type": "string"},
            "check_in": {"type": "string", "format": "date"},
            "guests": {"type": "integer", "enum": [1, 2, 3, 4]},
        },
        "required": ["city", "check_in"],
        "additionalProperties": False,
    },
}

client = anthropic.Anthropic()
response = client.messages.create(
    model="claude-opus-5-6",
    max_tokens=1024,
    messages=[
        {
            "role": "user",
            "content": "Plan a New York to Tokyo trip for 3 people, leaving June 1, 2026",
        }
    ],
    tools=[flights, hotels],
)
```